**Starting sandboxes after a restore on Kubernetes**

*Self-hosted Claude Managed Agents on Kubernetes, backup restored, old server running. How do I get the sandboxes going? We have three environments.*

First start any workers that you stopped for the restore. Then change to the top directory of the old release's archive and deploy the sandbox chart, which also restarts the dispatcher:

```bash
helm upgrade cma kubernetes/chart --namespace cma -f cma-values.yaml --wait
```

One run covers one environment, so you need three runs. Each time, substitute that environment's own Helm release name (`cma` above), namespace, and sandbox values file (`cma-values.yaml` above).

Save your files before you do this: starting the sandboxes permanently deletes the `/workspace` files of sessions created since the backup, even with idle cleanup off.